**Handing a conversation to another worker**

A background job picks up a Claude Opus 5.5 conversation that a different process began, and it builds a fresh Claude API request from the stored `system`, `tools`, and messages, thinking blocks included. Provided that content is unchanged, the thinking stays valid. Splitting the history into two branches at that point works equally well. Nothing ties a thinking block to a session, an ID, or a user: the prefix check on models with preserved thinking asks only whether the content before the block is the same.